**My calendar is packed and I never have time to prep for meetings. What would Claude Duet actually send me in the morning?**

Every morning Claude Duet, Anthropic's proactive agent for work, sends a short brief. It may include your priorities, overnight updates, and prep for the day's meetings, such as the proposal you're meant to read, who will be on your calls, and a recap of the latest discussions. It also flags calendar conflicts ahead of time, like a meeting scheduled over a trip to the airport, and offers to make adjustments. As the day goes on, it tells you what's urgent and what can wait.